**Briefing: inputs, tools and outputs in Claude Code Action**

*For maintainers of GitHub workflows that use anthropics/claude-code-action.*

**Inputs.** Configuration centers on two unified inputs, `prompt` and `claude_args`. The project lists them under the feature name "Simplified Configuration" and describes them as aligned with the Claude Code SDK.

**Tools.** The action gives Claude access to GitHub APIs and to file operations. More tools can be turned on through configuration. The repository's Configuration document covers MCP servers, permissions, environment variables and advanced settings.

**Outputs.** The structured outputs feature returns JSON results that have been validated. Those results automatically become GitHub Action outputs, which is meant to support complex automations.

**Versions.** Workflows written for v0.x have an upgrade path to v1.0. The README states that v1.0 "simplifies configuration while maintaining compatibility with most existing setups." The word "most" matters here, because the claim does not extend to every existing setup. The Migration Guide provides step-by-step instructions for updating workflows from v0.x to v1.0.

**Suggested reading by task.** A maintainer upgrading an older workflow would go to the Migration Guide. For input parameters and workflow configuration, the Usage Guide is the relevant document. For permissions and advanced settings beyond the GitHub API access and file operations that the action already provides, the Configuration document applies.